A study aid built on lecture transcripts has two needs: passing the transcripts to Claude as documents, and showing students where a statement came from. The Claude API release of January 23, 2025, spoke to both. The Messages API began supporting plain text documents, along with custom content documents, and source attribution for information launched under the name citations.